**`/v1/vaults/{vault_id}/credentials`: the prefix shared by all credential endpoints**

`/v1/vaults/{vault_id}/credentials` begins the path of every credential endpoint in the Claude Managed Agents API (beta). The prefix mirrors how the data is arranged. A credential is a single secret, and it lives inside a vault, which is the store where Anthropic manages credentials on a developer's behalf. The `{vault_id}` segment names that parent. Operations on one specific secret add the credential's own ID after the prefix.

```
/v1/vaults/{vault_id}/credentials
/v1/vaults/{vault_id}/credentials/{credential_id}
/v1/vaults/{vault_id}/credentials/{credential_id}/archive
/v1/vaults/{vault_id}/credentials/{credential_id}/mcp_oauth_validate
```